Swapping only the model ID from Claude Sonnet 5.5 to `claude-sonnet-5-6` also changes a setting the developer may never have written down. Requests that used to run at `high` now run at `medium`, because the default moved with the December 21, 2026 release. If the app depended on the old level, the remedy is to compare a few levels and name the chosen one in the request. The setting is effort, and the model with the new default is Claude Sonnet 5.6.